A cloud engineer at a media company has been asked to get Claude for the wider staff. His company habitually buys software through its Amazon Web Services relationship, and he wonders whether Claude can be bought there or only from Anthropic directly.

The Claude Enterprise plan is available through the AWS Marketplace, at aws.amazon.com/marketplace/pp/prodview-nnvi6wff6ef6m. That listing is a third way to get the plan, alongside the two direct routes. One of those is self-serve, purchased online at claude.ai/create/enterprise. The other is sales-assisted, arranged by contacting Anthropic's Sales team at claude.com/contact-sales. Since his company prefers to buy through AWS, the engineer can start from the AWS Marketplace listing.